Lucía reviews a pull request for a tutoring platform's browser classroom. The new code deletes a student's tile when the student leaves, and she asks whether anything else about that person needs tidying up.

The platform runs on the Zoom Video SDK for Web, where the `user-removed` event fires when participants leave. In the example from the Zoom plugin, a partner-built Claude plugin, the handler does two things for each departed person: it removes their interface elements and it cleans up their video.

```javascript
client.on('user-removed', (payload) => {
  payload.forEach(user => {
    console.log('Left:', user.displayName);
    removeParticipantUI(user.userId);
    // Clean up their video
    stream.detachVideo(user.userId).catch(() => {});
  });
});
```

The pull request had only the first step, so Lucía asks for the `stream.detachVideo(user.userId)` line. The trailing `.catch(() => {})` attaches an empty handler, which discards any error from that call.